How many reuse markers does a crochet-abbreviation checker need? Its prompt holds instructions, a glossary and a style sheet, none of which change, followed by whichever pattern a user pastes in. The developer planned to mark all three fixed pieces.

With prompt caching on the Claude Messages API, one cache breakpoint is sufficient in most cases. A breakpoint is a `cache_control` field on a content block, and cache writes happen only at the marked block. Putting it on the last block that is identical across requests means each later request reads that same entry. In Python:

```python
system=[
    {"type": "text", "text": instructions},
    {"type": "text", "text": glossary},
    {"type": "text", "text": style_sheet,
     "cache_control": {"type": "ephemeral"}},
]
```

The pasted pattern varies per request, so it goes after the breakpoint and stays unmarked.